**If I read Anthropic's help article about the April 2024 Consumer Terms update, have I basically read the terms?**

No. The Claude Help Center article "Terms of Service Updates" was a summary of key changes to the Consumer Terms of Service that took effect April 15, 2024, and it was not the complete text. Anthropic encouraged users to read the updated Terms of Service in full. The article briefly covered four items: the reorganized and simplified wording, the definition of "Providers," software updates, and open source software. For details such as which disclaimers and limitations of liability extend to Providers, or how open source licenses interact with the terms, the full document is the place to look.